**Q: What's in a sitrep from claude-tag-oncall?**

A sitrep is a situation report: a short status update that the `incident-sitrep` skill posts in a Slack incident channel while the incident is still live. It gives late arrivals and people outside the team the current picture. Each one from the claude-tag-oncall plugin contains a two-sentence TL;DR, the impact, what changed since the last update, what's in progress and who has it, what's needed, the time of the next update, and one chart. Someone who joins the channel midway through an outage can read it to see where things stand.